`@anthropic-ai/sdk` is the npm package for the Anthropic TypeScript SDK, installed with `npm install @anthropic-ai/sdk`. Its default import, `Anthropic`, constructs a client. Awaiting `client.messages.create` sends a Messages API request and yields a message whose `content` holds the reply. The request below targets Claude Opus 5.6 and uses the snake_case field `max_tokens`:

```typescript
import Anthropic from "@anthropic-ai/sdk";

const client = new Anthropic();
const message = await client.messages.create({
  model: "claude-opus-5-6",
  max_tokens: 1024,
  messages: [{ role: "user", content: "Hello, Claude" }]
});
console.log(message.content);
```